**Q: I'm new to MCP Apps. I added a `keySource` variable to my widget to mark its election key as coming from the server or the client, but the other copies in the Claude conversation don't see it. What did I miss?**

Siblings know only what you send over the `BroadcastChannel`, so `keySource` has to travel in the broadcast payload. Add it in three places: the messages that `announce()` posts, the `born` reply that answers a sibling's `hello`, and the value type of the `peers` Map that stores what siblings sent. In TypeScript:

```ts
type KeySource = "server" | "client";

const peers = new Map<
  string,
  { orderKey: number; seq?: number; instanceId: string; keySource: KeySource }
>();

function announce() {
  channel.postMessage({ type: "hello", instanceId, orderKey, seq, keySource });
  channel.postMessage({ type: "born", instanceId, orderKey, seq, keySource });
}

// Inside channel.onmessage:
if (msg.type === "hello") {
  channel.postMessage({ type: "born", instanceId, orderKey, seq, keySource });
}
```

Each copy can then read a sibling's `keySource` and refuse to compare a client timestamp with a server one.